**Searching for the endpoint that launches the batch**

A museum's cataloguing tool has 600 scanned donation letters to index. Its developer enabled parallel background processing on the agent and is now hunting for the API call that kicks a job off.

No such call exists. In Claude Managed Agents (beta), enabling dynamic workflows gives the agent the ability to start workflow runs, which are agent-written programs that run many agents in the background. The agent itself determines when to start one.

The developer has two ways to influence that choice. One is an instruction in the agent's system prompt describing when a run is appropriate. The other is the `user.message` that describes the work: create a session as with any agent, then write something like "Index these 600 letters, and use a workflow run for it."

Workflows need the `multiagent_20261001` type, which Amazon Bedrock doesn't offer.